An IT administrator, Grace, wanted to stop Claude from deleting files on a shared build machine, so she added a rule that forbids the remove command. In testing, a file was deleted anyway, once through `/bin/rm` and once through `find -delete`.

Her rule was the Claude Code deny rule `Bash(rm *)`. Bash permission rules match the literal command string, not the underlying executable. Neither `/bin/rm` nor `find -delete` fits the text of that pattern, so the rule blocks neither.

To block such commands, Grace should use a PreToolUse hook. She defines it under the `"hooks"` key in `settings.json`, with the shell tool as its matcher:

```json
"matcher": "Bash"
```

The matcher must be a single string and is case-sensitive, so `"bash"` would never fire. Running `/hooks` shows whether the hook is active.